A procurement manager finds that a supply agreement says one thing about termination and a later amendment seems to say another, in wording that could be read two ways. He hopes a tool can tell him which version wins. The amendment-history skill in the commercial-legal plugin, from Anthropic's claude-for-legal repository, does not make that call. It does not determine which document controls when the base agreement and an amendment conflict, because that is a legal interpretation question. It flags the conflict and routes it to Legal. The same restraint applies to unclear wording: the skill does not infer what an amendment means when the language is ambiguous. It quotes the language exactly and flags the ambiguity for Legal. The manager gets the exact text and a flag, and the interpretation is left to Legal.